**The `Other` reason code in `daily-production-report`**

`Other` is a downtime reason code that the `daily-production-report` skill in the Claude for Manufacturing plugin never allows into a cause ranking. Before ranking by reason code, Claude counts the events and minutes coded `Other` or left blank and states that share as a finding of its own, for example: "18 of 39 events, 46%, carry no usable reason code." Only the named codes are then ranked, with the caveat that the picture is incomplete by that share.